**Shortcut plugin in Claude Code: what does it do for a developer?**

The plugin's listing in the Claude marketplace describes three things a developer can do with Shortcut from Claude Code. The first is pulling up the story being worked on. The second is getting that story's suggested branch name. The last comes when the work ships, at which point the developer can have Claude move the story to Done. Taken in that order, the steps follow one story from the start of coding to its completion.